**No bucket in AWS yet: can the setup start?**

An engineer has picked an AWS account, a bucket name and a region for Enterprise Frontier Safeguards (EFS, beta) customer-owned storage, but nothing has been created in Amazon S3. The setup can begin anyway. Those planned details can go to Anthropic now, and the Claude Console will fill in the setup file from them. The step that accepts them ahead of the bucket's creation is registering the bucket through the Admin API.